**Q: Before I try it, I'm curious how widely used the Commit Commands plugin is. Is there an install count anywhere?**

Its marketplace listing on claude.com showed 171,244 installs. That figure appeared on the page for Commit Commands, the plugin that provides the `/commit`, `/commit-push-pr` and `/clean_gone` commands for committing, pushing, creating pull requests and removing local branches deleted from the remote. The number is labeled as installs, and it reflects what the listing displayed at one point in time. The same listing also carried a link for viewing the plugin source.